Capping what an entire organization spends on pull request reviews each month takes a deliberate step, because no review-specific cap is in place beforehand, not even during a plan trial. The step happens at claude.ai/admin-settings/usage, where a monthly limit is configured for one service and then covers the organization as a whole. That service is listed as Claude Code Review.